**`/webinars/{webinarId}/registrants`**

`/webinars/{webinarId}/registrants` is the Zoom REST API path for the registrants of a given webinar. The webinars reference in the partner-built Zoom plugin, part of the anthropics/knowledge-work-plugins repository, shows two methods on it: `GET` lists the webinar's registrants and `POST` adds a registrant. The path extends the webinar's own address, `/webinars/{webinarId}`, with a `registrants` segment.

```bash
GET /webinars/{webinarId}/registrants
POST /webinars/{webinarId}/registrants
```